**Porting our Claude Managed Agents client from Python to Go. What's the event for saying yes or no to a tool call, and do the field names change?**

The event is `user.tool_confirmation`, and it carries two values: the event ID of the tool call and your decision, `"allow"` or `"deny"`. In Python it looks like this:

```python
client.beta.sessions.events.send(
    session.id,
    events=[
        {
            "type": "user.tool_confirmation",
            "tool_use_id": event_id,
            "result": "deny",
        },
    ],
)
```

The names do differ by SDK. Go and C# spell the ID parameter `ToolUseID` and the decision `Result`. Java uses `toolUseId`, and PHP uses `toolUseID`. The ID you pass is that of the event in which the session emitted the tool call. Managed Agents is a beta feature.